A game studio generates character dialogue with Claude Opus 4.8 and filters player names with Claude Haiku 4.5. Moving to Claude Models on Google Cloud (Google managed), a developer copies both names from the studio's Claude API settings, then notices that one of them does not match the platform's listing.

The older model is the mismatch. On the Google managed offering, models from before the Claude 4.6 generation separate the snapshot date with `@` where the Claude API uses a hyphen:

```text
claude-{name}-{major}-{minor}@{YYYYMMDD}
```

So `claude-haiku-4-5-20251001` must be written `claude-haiku-4-5@20251001`. Claude Opus 4.8 needs no edit: for the 4.6 generation and later, the format on this platform matches the Claude API, and `claude-opus-4-8` carries over as is. The developer changes only the single character before the date in the Claude Haiku 4.5 entry.